**Glossary: terms that govern thinking and retention on Claude Fable and Mythos models**

**Model-bound thinking blocks.** A thinking block carries a model's reasoning from an earlier turn. Blocks from Claude Fable 5.1 are tied to that model. Three other models can read them (Claude Mythos 5.1, Claude Fable 5.2, Claude Mythos 5.2), and the rest drop them.

**Preserved thinking.** The behavior introduced with Claude Fable 5.1 under which editing earlier turns of a conversation invalidates thinking blocks. An opt-in beta provides controls for it on the Claude API, Claude Platform on AWS, Amazon Bedrock and Vertex. Availability of that beta on Foundry is unconfirmed.

**History-editing check.** The API's enforcement of that rule, with a scope decided model by model:

| Model | Enforcement |
|---|---|
| Claude Fable 5.2, Claude Mythos 5.2 | every account |
| Claude Mythos 5.1 | by default on the Claude API, Vertex and Foundry |
| Claude Fable 5.1 | edited history might or might not get a 400 |

**August 31, 2026.** The dividing date for Claude Fable 5.1 on Bedrock and Vertex. Accounts and projects whose first use of Claude there came on or after that day receive the 400 for edited history. Those that started earlier might or might not.

**Covered Model.** A model that requires 30-day data retention. Claude Fable 5.1 and Claude Fable 5.2 both carry this label.

**ZDR.** Zero data retention. A ZDR organization that calls Claude Fable 5, Claude Fable 5.1 or Claude Fable 5.2 gets `400 invalid_request_error`. For Claude Fable 5.1, ZDR is possible only when Anthropic expressly authorizes it.